Horizontal scaling of the Model Context Protocol (MCP) works without sticky sessions because the 2026-07-28 release moved the protocol to a stateless core. With that in place, attention for mission-critical deployments that span regions and availability zones goes to reliability, load distribution and failover. Those three concerns are what the MCP Enterprise Interest Group examines under the scope heading Scalability and Resilience.